**Q: My understanding is that once an Anthropic federation issuer is archived, none of the rules pointing at it will exchange tokens anymore. Have I got that right?**

You have. The `anthropic_federation_issuer` resource in the Anthropic Terraform provider, which registers an external OIDC identity provider, exposes a read-only string attribute called `archived_at`. If it is set, all rules that reference the issuer reject token exchange.

A second read-only attribute, `archived_by_actor_id`, identifies who did the archiving. It holds the tagged ID of that actor, prefixed with `user_` or `svac_`. Destroying or replacing the issuer in Terraform archives it, and Terraform refuses to do either while `deletion_protection` is `true`, its default.